Step-by-step analysis is a prompting technique for Claude's vision feature that replaces a simple question with a methodology. In the Claude Academy course on Claude with Google Cloud's Vertex AI, this prompt helped Claude reach the correct count of 12 marbles by numbering each object and then checking the total another way:

```
Analyze this image of marbles and determine the exact count using this methodology:
1. Begin by identifying each unique marble one at a time. Assign each a number as you identify it.
2. Verify your result by counting with a different method. Start from the bottom-left corner and work row by row, from left to right.

What is the exact, verified number of marbles in this image?
```